**Q: Sentence starters: allowed or not in `k12-lesson-differentiation`?**

That depends on who supplies the thinking. The ELA reference of Anthropic's `k12-lesson-differentiation` skill rejects sentence starters that answer the task for a below-level student. Its example is "The author argues that slavery was wrong because…", which already states the author's argument. It accepts sentence supports that structure the student's own thinking without completing it. "The author argues that ______ because ______" leaves both the argument and the reason to the student. Other accepted examples are "My claim is ______. One reason is ______." and "The author uses ______ to show ______."